`trace_stats` (type `object[]`) is a diagnostic that the hillclimb adapter's `load()` returns in memory, together with `warnings` and `errors` (both `string[]`), in Claude Platform's eval report tooling. `build-report.mjs` prints the three to stderr, and only under `--check`. Before it writes `state.json` or `report.html`, it strips them, because they can contain absolute paths and filesystem error text.

```ts
warnings?: string[],
errors?:   string[],
trace_stats?: object[],
```